**Our setup has the Learning Commons connector turned on. What does the K-12 lesson plan creation skill expect Claude to do with it, and when?**

With the Learning Commons Knowledge Graph connected, Step 2 (Ground in standards) of Anthropic's k12-lesson-plan-creation skill has Claude follow the section for the lesson's subject in `references/learning-commons-kg.md` and make those calls before any drafting begins. Skipping the graph while it is connected is labeled a critical failure by the skill. From each call, Claude takes only what that call specifies. It then goes directly to Step 3, building the lesson, and does not post a chat summary of what it found.